**Which manual actions get blocked by Claude Tag read-only mode?**

*Need the list before I announce this to staff.*

Claude Tag read-only mode, an organization setting that complements the beta Claude Tag API for Claude Enterprise organizations, makes claude.ai and Slack refuse five kinds of change by a person:

1. Turning Claude on or off
2. Changing other setting values, such as instructions and the model
3. Attaching and detaching Claude Tag Bundles, which give Claude access to things such as repositories
4. Setting up or removing a channel in claude.ai's administrative settings
5. Disconnecting a Slack workspace in claude.ai

Mention in your announcement that organization owners are refused too. There are also exceptions to these rules: people can still edit what a Bundle holds, for instance.